**Is `page` a page number on the compliance groups endpoint?**

*I assumed I could send `page=2` to the Claude API's `/v1/compliance/groups`. Then I noticed the `next_page` value looks like base64, so I figure I can decode it and build my own. Right?*

Neither approach is how it works. The optional `page` query parameter of `GET /v1/compliance/groups` takes the pagination token that a previous response returned in its `next_page` field, and passing that token retrieves the next page of results:

```bash
curl "https://api.anthropic.com/v1/compliance/groups?page=$NEXT_PAGE" \
    -H 'anthropic-version: 2026-10-21' \
    -H "Authorization: Bearer $ANTHROPIC_COMPLIANCE_API_KEY"
```

Here `$NEXT_PAGE` holds the token as received. Treat it as an opaque string: don't parse it or interpret its contents, because the format may change without notice.